The month after a stock-photo site takes on a Priority Tier commitment for its Claude captioning service, the internal spending chart falls almost flat. Request volume is unchanged, and the product manager asks whether tracking broke.

Tracking is working as designed. In Claude Platform's beta Usage and Cost Analytics API, requests under a Priority Tier commitment are counted on `GET /v1/organizations/analytics/usage`, where they carry `service_tier: "priority"`. On `GET /v1/organizations/analytics/cost`, those same requests add zero token cost. The fee for the commitment isn't in the analytics data either, so `/cost` alone understates what the captioning service costs the company.

To show that traffic continues, query `/usage` with `group_by[]=service_tier` and plot the `priority` rows. A complete spending chart has to add the commitment fee from outside this API, and billed amounts come from the invoice.